**Autocomplete, file pickers and added message context in MCP**

An autocomplete list needs options to suggest, a file picker needs documents to show, and a message on its way to Claude may need extra context attached first. All three jobs involve the application obtaining data at a time its own code chooses. On a Model Context Protocol (MCP) server, the primitive that commonly handles them is the resource, which is app-controlled rather than controlled by Claude or by the user.